When an internal Model Context Protocol (MCP) server's name resolves into `10.0.0.0/8`, `172.16.0.0/12`, or `192.168.0.0/16`, self-hosted Claude Managed Agents needs that name in two lists before it connects. The first is the general allowlist, `mcp.allowed_hostnames`. The second, where the entry carries no port, is `mcp.private_hostnames`. Edit both in the settings file as shown, and then apply the change:

```yaml
mcp:
  allowed_hostnames:
    - tools.internal.example.com
  private_hostnames:
    - tools.internal.example.com
```